Bidders using an auction house's lot adviser ask "why that estimate?" and the conversation sent to Claude contains no estimate at all. The Python loop checks whether the work is finished, breaks out, and saves the response only when more tool calls are coming.

The two steps are in the wrong order. In a Claude API tool loop with thinking, every response is appended as an assistant message before `stop_reason`, the field that says why the response ended, is examined. That way the final answer and its thinking blocks enter the history for later turns.

```python
response = client.messages.create(
    model="claude-opus-5-6",
    max_tokens=16000,
    thinking={"type": "adaptive", "display": "summarized"},
    tools=[get_record],
    messages=messages,
)
messages.append({"role": "assistant", "content": response.content})
if response.stop_reason != "tool_use":
    break
```

These lines sit inside `while True:`, with `get_record` as the tool definition. The loop goes on to run tools while `stop_reason` is `"tool_use"` and exits on any other value.